**Review cards: ID headers and credential checks in self-hosted Claude Managed Agents**

**Card 1. Which headers tie a model call to a session, agent, and environment?**
`anthropic-managed-agents-session-id` holds the ID of the session that the call serves. `anthropic-managed-agents-agent-id` and `anthropic-managed-agents-environment-id` hold the IDs of that session's agent and environment. A call has up to three of them.

**Card 2. When does the self-hosted server send them?**
Only when the Claude API is its inference provider, the service that answers model calls. Anthropic can then attribute usage to a session, an agent, or an environment.

**Card 3. Which setting turns them off?**
None exists.

**Card 4. Which recurring Claude API requests lack them?**
The credential checks. With the Claude API as provider, the server confirms that its credential for model calls is valid at startup and every 60 seconds afterward, unless you change `health.check_interval`. The checks run no inference.

**Card 5. The provider is Microsoft Foundry. Are the headers sent?**
Never. Those calls do have the `User-Agent` header, which names the server software and version, and the body field `metadata.user_id`.

**Card 6. Does Microsoft Foundry take Anthropic out of the picture?**
It removes the direct connection, since the server connects to Microsoft Foundry. Anthropic still operates the model and processes the calls.

**Card 7. On a Claude API call, what identifies your organization?**
The server's credential. The `User-Agent` header and the default `metadata.user_id` label, `cma-server`, don't identify your deployment on their own.